# How to trace a session's failing requests through the self-hosted Agent Proxy

Use these steps when a Claude Code session's requests fail at a self-hosted Agent Proxy or never arrive there.

## 1. See whether the proxy received anything

The proxy's log is JSON lines on standard error, or in the file that `SELF_HOSTED_AGENT_PROXY_LOG_FILE` names. Run a test session and read the log. If nothing appears, check the runner's Claude Code version and any `claude` launched by a wrapper script or lifecycle hook. Sessions can connect directly when one of these lacks Agent Proxy support, or when a wrapper drops the runner's environment. Update every `claude`, have every wrapper pass the runner's environment through, and apply the runner egress rule.

## 2. Handle `proxy unavailable: the Anthropic API could not be reached`

Confirm that the proxy's machine reaches the Anthropic API, and that no device removes headers or query parameters from the traffic.

## 3. Read the `API:` line of `doctor`

On the proxy's machine, as the proxy's account, run this by the full path of its `claude`:

```
claude self-hosted-agent-proxy doctor
```

On a VM whose systemd unit sets `SELF_HOSTED_AGENT_PROXY_KEY_FILE`, add `--key-file <path>` with the same path. Should the `API:` line say `refused to trade the agent proxy key`, skip ahead to the words after `deleted or different environment:`. They give the reason to act on, while the earlier text lists several causes.

## 4. Look for a runaway session

Load can produce the same `proxy unavailable` error. Anthropic can refuse the proxy's calls when sessions behind your proxies send an unusually high number of requests, as a session stuck in a loop does. Stop that session.